**Are small edits exempt from review? I'd like the Claude for commerce merchant agent to fix listing typos on its own.**

No write is exempt. In the open-source Claude for commerce blueprint, everything the merchant agent proposes to change is staged first: listing updates, price changes, inventory actions, promotions, and campaigns alike. Each staged change gets a server-generated ID, and the operator sees it as a preview card. Your typo fix is a listing update, so it takes effect only after a person approves it outside the conversation. Replying "yes, go ahead" to the agent won't do it, because an approval typed in chat approves nothing.